A university's platform team already has a content scanner that outputs scores and rule names. It sits behind a gateway that gzips responses and redirects old paths. A developer wants it to judge Claude requests without rewriting its output.

Inference hooks, for Claude Enterprise organizations only, can call the scanner as an AI security server, the HTTPS service that returns allow or deny verdicts. Unknown fields in the verdict body are ignored, so the scanner's own fields can sit beside the documented ones:

```json
{
  "action": "allow",
  "scanner_score": 0.02
}
```

The gateway needs more attention. Anthropic reads at most 64 KiB of the response body, so long reports must be trimmed. The body must be uncompressed, so gzip has to be off for this route. Redirects are not followed, so the configured URL must answer directly. Cookies are ignored, so nothing should depend on them.